**How do I test that the Claude API reviews Auto mode actions?**

*I manage Claude Desktop on 3P with `inferenceProvider` set to `anthropic`. How can I prove that the provider is doing the Auto mode safety review, and what does a pass look like?*

Follow the procedure called "Test Auto mode checks on one device", beginning at the step **Start a Code session in Auto mode**. Repeat it for each model that your users can select. Ignore any instruction about the **Server-side Auto mode checks** setting, since it does nothing with this provider.

Read the outcome in the diagnostic report. A pass requires both conditions: a `verdict` line is present and a `no_verdict` line is absent. Finish the tests before Claude Code's built-in safety check, which covers unreviewed actions, ends on February 16, 2027.